`team_chat:update:pin_message` is the granular OAuth scope for the Zoom Team Chat endpoint Perform operations on the message of channel, and it has no `:admin` variant. Five other message scopes share that trait: `team_chat:read:list_pinned_messages`, `team_chat:read:list_scheduled_messages`, `team_chat:delete:scheduled_message`, `team_chat:read:list_bookmarks` and `team_chat:update:bookmark`. Together they cover pins, scheduled messages and bookmarks. The listing is in `granular-scopes.md`, which belongs to the Zoom plugin in Anthropic's `knowledge-work-plugins` repository.